Tomasz, an office administrator, has been asked to arrange a farewell dinner for a retiring colleague on Friday. He has three candidate places in mind and needs to know which one has room that evening, then secure it.

The Yelp plugin for Claude lets a user check reservation availability and book a table on Yelp. One condition applies: this works for supported restaurants only. Tomasz therefore shouldn't assume that all three of his candidates can be checked or booked this way. Where a restaurant is supported, he can look at its availability for Friday and then make the booking, which takes place on Yelp. The plugin is available from the Claude marketplace at claude.com/marketplace/plugins/yelp.